**Timeline: from JetBrains' early tools to the Junie coding agent**

This timeline follows Anthropic's customer case study on JetBrains, a maker of integrated development environments (IDEs). The case study dates two of the milestones and leaves the others undated.

**Since 2000.** JetBrains has been helping developers work efficiently. Its mission is to make the development process more productive and enjoyable, and it pursues that mission by creating tools that understand developers' work and how they write code.

**Arrival of generative AI (undated).** As large language models and generative AI emerged, JetBrains saw an opportunity to transform its approach.

**Model selection (undated).** Multiple AI models were evaluated, and JetBrains settled on Claude in Amazon Bedrock, AWS's fully managed service. The company cited Claude's performance on code-related tasks along with the benefits of the service. One of those benefits was Bedrock's Converse API, which needs minimal customization and so gave JetBrains substantial development efficiencies.

**Customer validation (undated).** Demand from users confirmed the decision. Vladislav Tankov, AI Director at JetBrains, said: "Our customers actively requested Claude integration in our AI assistant—some contacted our technical leads directly through LinkedIn."

**January 2025.** JetBrains launched Junie, a coding agent designed to handle tasks of any complexity for developers. The launch proposed a new way of working with AI tools in JetBrains IDEs, in which the agent acts as a collaborator in a project. Besides proposing solutions, Junie can run and test code and explore the entire project.